**Why a task may stop while Desktop is disconnected**

You might reconnect Claude Desktop and find that a Claude Code task ran for a while without you and then halted. One possible cause, when you use a Claude account, is that the sign-in the task depended on expired. Losing the Desktop connection doesn't have to end the work, but an expired sign-in can. This pair of behaviors applies to SSH sessions in the Code tab, the sessions that run over an SSH connection.